Grok Build, an AI coding platform on Claude Marketplace, is described in its listing as working where a team already works. The listing names four places: desktop, mobile, Slack and the issue tracker the team already uses. It also makes a broader claim about integration with existing tools: "If it's in your toolchain, Grok Build can use it."